**Using an AD FS `urn:` identifier for Claude Desktop sign-in**

An AD FS relying-party identifier (`urn:…`), or another identifier whose scheme is not a web address, became usable in Claude Desktop's managed sign-in configuration with v2.9939.2 (2026-09-24). The app passes it to the identity provider unchanged, while a value lacking any scheme still goes out as `https://<value>`. Rollout order matters: older releases take web addresses only and disregard the entire sign-in object if it contains such an identifier, so wait until all devices have updated. The identifier goes in the `resource` field of `inferenceIdpOidc` or `inferenceGatewayOidc`.